Halfway through adding prebuilt video calls to an internal training portal, Marcus runs his install command and it stops with a complaint about his React version: `peer react@"^18.0.0"`.

This error appears among the common issues in the Zoom plugin's `ui-toolkit/web` skill, the reference for the Zoom Video SDK UI Toolkit. A peer dependency is a package version that a library expects the host project to provide. The skill notes that React support depends on the UI Toolkit version, so its fix is to use the React version that the installed UI Toolkit package requires.

Marcus checks the peer dependencies of the version of `@zoom/videosdk-zoom-ui-toolkit` he is installing and aligns his project's React version with them. React 18 is common, according to the skill, but the installed package's peer dependencies decide. He then repeats the install:

```bash
npm install @zoom/videosdk-zoom-ui-toolkit jsrsasign
npm install -D @types/jsrsasign
```